**The skills of the Legal Productivity Plugin and where they live**

Anthropic's Legal Productivity Plugin, one of the plugins in the anthropics/knowledge-work-plugins repository, includes six skills. Each is a named body of guidance for one kind of legal work, stored as a `SKILL.md` file in its own directory.

Three of the skills concern documents and regulation. The `contract-review` skill deals with analyzing contracts against a playbook, classifying deviations and generating redlines. Screening criteria for non-disclosure agreements, the rules for classifying them and recommendations on routing belong to `nda-triage`. The `compliance` skill addresses privacy regulations (GDPR, CCPA), the review of DPAs (data processing agreements) and data subject requests.

The other three concern responses, risk and meetings. Under `canned-responses` fall template management, response categories and escalation triggers. The `legal-risk-assessment` skill supplies a risk severity framework, classification levels and escalation criteria. Finally, `meeting-briefing` covers a methodology for meeting prep, the gathering of context and the tracking of action items.

The plugin's README lays out the `legal/` folder as follows, with the six skills sitting beside five command files:

```
legal/
├── .claude-plugin/plugin.json
├── .mcp.json
├── README.md
├── commands/
│   ├── review-contract.md
│   ├── triage-nda.md
│   ├── vendor-check.md
│   ├── brief.md
│   └── respond.md
└── skills/
    ├── contract-review/SKILL.md
    ├── nda-triage/SKILL.md
    ├── compliance/SKILL.md
    ├── canned-responses/SKILL.md
    ├── legal-risk-assessment/SKILL.md
    └── meeting-briefing/SKILL.md
```

Names differ slightly between the two directories: the command file is `review-contract.md` while the skill is `contract-review`, and `triage-nda.md` sits across from `nda-triage`. The plugin's disclaimer asks users always to verify conclusions with qualified legal professionals, since it does not give legal advice.